**Question: I need to summarize 250,000 product reviews with Claude. Can they all go into one submission to the Message Batches API?**

No, you will have to split them. One batch in the Claude Message Batches API holds up to 100,000 requests or 256 MB. At one request per review, 250,000 reviews need at least three batches, for example two of 100,000 and one of 50,000.

Check the total size as well as the count. The 256 MB cap is a limit of its own, so large requests can fill a batch before it reaches 100,000 entries. If your reviews come with long prompts, measure the payload and start a new batch when you approach either limit.